**Q: Claude Code told me "Model switch to Opus 4.6 was blocked by a PreModelSwitch hook: Opus 4.6 is retired for this project. Use a newer model." Did Anthropic retire it?**

That sentence isn't an announcement from Anthropic. It was written by a PreModelSwitch hook, a hook that can approve, deny, or ask for confirmation of a model switch in Claude Code. A hook can supply its own reason when it denies a switch or asks you to confirm one, and Claude Code prints that reason after the colon. Your session keeps the model it was already running. Either do what the reason asks, which here means choosing a newer model, or pick any model your hooks allow.